**`UnsupportedProtocolVersionError`**

`UnsupportedProtocolVersionError` is the JSON-RPC error structure that SEP-2575, the Model Context Protocol (MCP) proposal created 2025-06-18, defines for requests in a protocol version the server does not implement. Its code is `UNSUPPORTED_PROTOCOL_VERSION`, equal to `-32022`. Its `data` object lists the versions the server supports and the version the client requested.

```ts
export const UNSUPPORTED_PROTOCOL_VERSION = -32022;

export interface UnsupportedProtocolVersionError extends Omit<
  JSONRPCErrorResponse,
  "error"
> {
  error: Error & {
    code: typeof UNSUPPORTED_PROTOCOL_VERSION;
    data: {
      supported: string[];
      requested: string;
    };
  };
}
```

SEP-2575 is a Final historical record; the current MCP specification is authoritative.